**Which test-split files are off limits?**

*Short version please. Claude API eval hillclimb, I'm the session proposing changes. I know test transcripts are banned. Anything else?*

Two more kinds. The full list for the test split (the cases held out from whoever proposes changes) is transcripts, artifacts and judge explanations, meaning the grader's written reasoning. Three actions are ruled out for each kind: opening the file, quoting from it, and embedding it. Reading a judge's explanation to understand a low test score therefore breaks the rule just as reading the transcript would. On a results page you build in addition to `report.html`, a link to the file stands where that content would have gone.